`downloadable` is an attribute on the entries that `client.beta.files.list(scope_id=session.id, ...)` returns for a Claude Managed Agents session. It matters because the session-scoped list holds the input files you mounted along with the outputs the agent produced. Python code that fetches outputs should check the attribute and skip each entry where it is false.

```python
files = client.beta.files.list(
    scope_id=session.id,
    betas=["managed-agents-2026-04-01"],
)
for f in files.data:
    if not f.downloadable:
        continue
    file_content = client.beta.files.download(f.id)
```